Noor's team has tuned its coding assistant carefully, with project instructions, hooks and company-wide policies. She expects the security scan in CI to follow the same configuration and is surprised that it does not.

That is the expected behavior of the Claude Security GitHub Action. A scan loads none of the repository's Claude Code settings, hooks, skills or MCP servers. It loads no `CLAUDE.md` file, not even a managed one. Remote managed settings and policy limits do not reach it either.

This differs from running the Claude Security plugin locally in a Claude Code session, where the directory's `.claude/` settings, hooks and `CLAUDE.md` apply as in any other session. In CI, Noor cannot count on them. A deny rule she wants to keep has to be passed through the action's `claude_args` input.